Model entitlements are configured from the model settings page in Admin settings. On that page, an admin on a Claude Enterprise plan chooses which models users have access to and which effort levels they can use, for specific roles or for the whole organization. Anthropic's Claude changelog described the feature as being in beta when it announced it on July 1, 2026.